**Respecting an owner's stored format for a payroll recap**

A small business owner who has saved a preferred format for reports should get the payroll summary in that format, and not a markdown file picked by default. To find the preference, Claude is directed to the `## Business context` block and its `Output preference` entry, following the shared style guide `shared/artifact-style.md`. This rule governs the final recap, Step 4, of plan-payroll, the skill in Anthropic's Small Business plugin (repository anthropics/knowledge-work-plugins) that forecasts cash, drafts reminders for overdue invoices and stages the payroll run.